**Inherited a Claude Fable 5.2 agent with piles of notes and rules, and it holds routine work. What's safe to prune?**

Four cleanups address caution that has built up over past sessions:

- **Stale memory notes:** Delete instructions like "never retry" once they are no longer relevant, because the model keeps following them.
- **Vague permissions:** Telling the model to act more freely is too vague, so list the routine steps it can take without approval.
- **Stop conditions:** A rule such as "stop and review at the first error" can block autonomous work. Remove or narrow the ones you don't need.
- **Exceptions:** Claude Fable 5.2 treats "never" as absolute, so state exceptions explicitly.

Don't prune your own confirmation step for risky or irreversible actions.